`claude auto-mode config` prints the four lists that configure Claude Code's auto mode classifier: `environment`, `allow`, `soft_deny` and `hard_deny`. Your settings are applied where you have set them, and the defaults fill in otherwise. The output is one JSON object in which every rule is a prose string, the same format that `claude auto-mode defaults` uses.

```bash
claude auto-mode config
```